**Dependency note: why `skills`, `tools` and `mcp_servers` are cleared together**

When a Claude Managed Agents (beta) session is created with `agent` set to an `agent_with_overrides` object, clearing a field means sending `null` (`None` in Python), or an empty array for a list field. Whether that succeeds can depend on another field's *effective* value, which is the value that the session ends up with: the override if one was sent, and otherwise the value inherited from the agent version.

Two dependencies exist.

1. **Skills depend on `tools`.** Skills require the `read` tool. If the effective `skills` list has entries, setting `tools` to `null` or `[]` returns a 400 error. If it is empty, the same override clears `tools`.
2. **MCP toolsets depend on `mcp_servers`.** An `mcp_toolset` entry in `tools` references one of the agent's MCP servers. While the effective `tools` still contains such an entry, clearing `mcp_servers` returns a 400 error. The fix is to override `tools` in the same request, leaving those entries out.

`system` and `skills` have no such conditions and can always be cleared, whereas an attempt to clear `model` always fails.

For an agent that has skills and MCP toolsets, this Python request empties all three lists at once, so neither check finds anything to reject:

```python
bare_session = client.beta.sessions.create(
    agent={
        "type": "agent_with_overrides",
        "id": agent.id,
        "skills": [],
        "tools": [],
        "mcp_servers": [],
    },
    environment_id=environment.id,
)
```

Deleting the `skills` line would trigger the first error for that agent, and deleting the `tools` line would trigger the second. Samples of this kind mostly need changes on Amazon Bedrock.